The client for a 3D-print quoting service collects tool requests from its helper agents in a queue and works through them only when the stream reports a pause. The developer is now moving the agents to async tools and asks whether that loop can stay.

It has to change. In a Claude Managed Agents (beta) multiagent session, a subagent's requests for the client are cross-posted to the primary thread, so they appear on the session stream. With async tools, the client answers each call at that call's own event, not from an idle event.

The handling therefore moves into the branch of the stream loop that sees the tool call. The reply is `user.tool_confirmation` with `tool_use_id` for an approval, or `user.custom_tool_result` with `custom_tool_use_id` for a custom tool. The server routes by that ID, so `session_thread_id` is left out.